Key rotation shouldn't wait on a Terraform edit, yet that's what happens when a Workload Identity Federation issuer on the Claude API carries inline keys: nothing rotates until the configuration is changed. With Anthropic's Terraform provider, avoid putting keys in the `jwks` attribute of `anthropic_federation_issuer`. Give the resource a `name` and an `issuer_url`, and let it locate its signing keys by OIDC discovery.